**Q: I built my first mod for Claude Code and a coworker wants to try it. Can Claude tell me what she has to run to install it, or do I have to work out the instructions myself?**

Claude can give you that. Mods come from Claude Mods, added in Claude Code 2.1.287 (October 1, 2026), which let plugins modify deeper behavior. Claude Code 2.1.290, released October 5, 2026, then improved the built-in `plugin-authoring` skill with sharing in mind.

After that change, Claude gives the one command that another person runs to install a mod you made. It also writes that command in a README's install section, so your coworker can find it there. The improvement requires version 2.1.290 or later, which `claude --version` will confirm.